When the only support for a trend is media hype, talk at conferences, or a competitor's announcement with no customer traction behind it, the trend counts as noise. Support from behavioral data, rising investment, action by regulators or demand from customers makes it a signal instead. This test for separating the two is given by the competitive-brief skill in Anthropic's product-management plugin.